**What code do I have to supply myself when streaming Managed Agents session events in Rust, and does it need another crate?**

The event-loop pattern for streaming Claude Managed Agents session events (SSE) with the Anthropic Rust SDK relies on two functions that you write. `approve` decides on a tool call that paused for approval, and `run_custom_tool` executes one of your custom tools. Each receives the tool's name and its input as a `serde_json::Value`, so run `cargo add serde_json`.

```rust
fn approve(name: &str, input: &serde_json::Value) -> bool { todo!() }
fn run_custom_tool(name: &str, input: &serde_json::Value) -> String { todo!() }
```

`approve` should ask a person or apply your own rule. It should deny when nobody is watching the run and never allow every paused call. The stream comes from the beta method `client.beta().sessions().events().stream(&session.id)`.